Two fixes exist, in order of preference, for a self-hosted Claude Managed Agents server that streams replies and fails only on long ones. The fallback is to stop streaming altogether, which requires the `gateway` provider and setting `inference.gateway.streaming` to `false` after raising read timeouts. The preferred fix is made in the model gateway and leaves streaming on: disable the gateway's buffering, the behavior that can hold a long reply back.